**Q: I'm new to Claude Code. What is a skill, really? Is it just a slash command?**

A slash-invoked workflow is one kind. Skills are extra capabilities in Claude's toolkit, written as markdown files, and they come in two forms. Some are reference material, such as an API style guide. Others are invocable workflows that you trigger by typing `/<name>`, such as a `/deploy` skill that runs your deployment checklist.

You can try some without writing anything, because Claude Code includes bundled skills such as `/code-review`, `/batch`, and `/debug`. You can also create your own for your team's reusable content and repeatable tasks.